A script written for a bird-identification chat on the Claude API sorts every tested setup by seconds and flags the top row as the winner. That row also gives worse answers on the eval than the team agreed to accept.

In a measured latency search, the sort needs a filter ahead of it. A configuration (one model, effort and thinking setting), taken with the combination of changes it carries, is eligible only when three things hold:

- It clears the quality bar.
- It holds any limit on the second wait, a second timing the team has capped.
- It sits within the cost limit per task.

Both results come from that pool: the fastest that costs no more per task than the current setup, and the fastest among all eligible ones. The flagged row misses the bar, so it can be neither.